# Walkthrough: adding a new Claude model to a gateway and testing it in PowerShell

A developer selects a newly available Claude model in Claude Code and gets a `Switched to` notice. A colleague sees `There's an issue with the selected model`. Both work through the company's LLM gateway, which maps the model names Claude Code sends to upstream models, and both symptoms fit a gateway that hasn't kept up with the new model.

The fix has three parts. Add the new name to the gateway's routing configuration. Re-run the routing check. If you distribute `ANTHROPIC_MODEL` or the default-model variables, update the managed settings too.

A streaming request also tests model routing, together with the endpoint and streaming pass-through. Send it from a developer machine and not from the gateway host, so that it travels the route developers' traffic takes. In PowerShell, store the JSON in `$body` and pipe it to `curl.exe`:

```powershell
$body = '{"model": "claude-sonnet-4-6", "max_tokens": 16, "stream": true, "messages": [{"role": "user", "content": "count to 3"}]}'
$body | curl.exe -N -X POST "https://llm-gateway.example.com/v1/messages" `
  -H "Authorization: Bearer <developer-key>" `
  -H "anthropic-version: 2023-06-01" `
  -H "content-type: application/json" `
  --data-binary '@-'
```

Repeat the call for each model name, changing the `model` value every time. A healthy gateway delivers `data:` lines progressively. A delay that ends with the complete response at once points to buffering at the gateway, which makes Claude Code stall.

For a full rollout verification, start `claude` afterwards and send a message. Where the organization uses fast mode, run `/fast` and note whether it reports fast mode as disabled or unavailable.